**Telling which agent created or completed a task**

When subagents or in-process teammates (members of an agent team) work with tasks in Claude Code, a hook may need to know which of them is acting. From Claude Code v2.1.290 onward, the JSON input for the `TaskCreated` and `TaskCompleted` events can carry that identity: the creator in the first case, the finisher in the second. It is not guaranteed to be present. The value is found in the common input field `agent_id`.